**Q: SEP-3415 is marked Final, so I can treat it as the definitive spec when implementing MCP Events, right?**

No. Final status means that SEP-3415, the proposal created on 2026-10-05 for the Model Context Protocol (MCP) Events extension, is kept as a historical record of the design in the form it was accepted. It is frozen at that point. If the protocol changed after finalization, the SEP does not show those changes. The authoritative requirements live in the current MCP specification and its changelog, so check your implementation of event subscriptions against those. The SEP remains useful for seeing what the accepted design was and why it was proposed.